**Design note: one call helper for comparing Claude API cost variants**

A cost experiment runs the same agent workload several ways, for example unmanaged and then with context editing. The Claude Cookbook's cost optimization notebook (August 9, 2026) sent every turn through one Anthropic Python SDK helper, shown here in shortened form with `MODEL`, `SYSTEM_PROMPT` and `TOOLS` as the shared model ID, prompt and tool list.

```python
def call(prefix, messages, **kw):
    create = client.beta.messages.create if "betas" in kw else client.messages.create
    return create(
        model=MODEL,
        max_tokens=2048,
        system=prefix + SYSTEM_PROMPT,
        tools=TOOLS,
        messages=messages,
        **kw,
    )

prefix = f"({tag} {time.time_ns()})\n\n"
r = call(prefix, messages, cache_control={"type": "ephemeral"})
```

**Method selection.** A variant that supplies `betas`, as context editing does with `context-management-2025-06-27`, is routed to `client.beta.messages.create`. All other variants use `client.messages.create`. The first line of the helper makes that choice, so the loop around it stays the same.

**Caching.** `cache_control={"type": "ephemeral"}` travels through `**kw` and arrives as a top-level argument. Supplying it on each turn leaves prompt caching on for the full conversation.

**Cold starts.** With caching enabled, a fair comparison needs every variant to begin with an empty cache. The notebook built a nonce, a one-time string made from the variant's `tag` and `time.time_ns()`, and placed it in front of the system prompt. The prefix was created once per variant and reused on all of that variant's turns, so caching still worked inside a run.